A general counsel in Denver is preparing a board update and needs to state when her state's AI statute takes effect, having heard that the date slipped. The AI Governance Currency Watch, a reference file in Anthropic's AI Governance plugin (anthropics/claude-for-legal), covers it. According to the file, as of May 2026 the effective date of the Colorado AI Act (SB 24-205) had been postponed to June 30, 2026 by SB 25B-004. It adds that a pending rewrite, which it calls the ADMT Framework, would push the date to January 2027.

Because that rewrite was still pending and the file warns that effective dates are shifting, she should not copy either date unchecked. The file names the Colorado Attorney General (coag.gov) as the place to verify.